A rep with a quota hears that his company may let an AI agent greet inbound buyers first, and he worries about what that would do to his numbers. He asks whether any seller has closed more business under such an arrangement.

One reported case comes from Anthropic. According to an article by sales development leader Carl Johnson, dated September 30, 2026, inside sales rep Ojas increased his output of closed won deals 2.5x after the Buying Agent launched. The Buying Agent is a Claude-powered chat agent, built on Claude Managed Agents, that sends buyers to checkout, gives a quick answer, or hands larger or more complex deals to a rep.

Johnson's explanation was focus: the agent allowed Ojas to concentrate on "highly educated and ready customers who just needed help getting across the line." The 2.5x figure is Johnson's report about one person's results.